**How to choose and start your first custom artifact in Claude**

A custom artifact is an interactive page that Claude builds from scratch when you describe what your work needs. These steps take you from no idea to a page with data in it.

1. **Match your need to a pattern.** Three examples combine saved entries, files, and Claude in different ways:
   - *Reviewers and checkers:* a submission portal in which Claude compares every draft with your voice and writing standards.
   - *Content tools:* a page on which Claude reworks your update for different channels.
   - *Analysis and decision support:* you give Claude your context, like your files, and see your options next to each other.

2. **Look at what coworkers built.** Explore is a page in beta, on the web and in the desktop app, for browsing shared artifacts. It has to be available in both your region and your organization. If it is, browse for more ideas, and when you like an artifact, make your own version of it.

3. **Describe the page and have Claude build it.** Explain what it's for in any conversation, answer Claude's questions, and then say, "Build this as an artifact."

4. **Tell Claude what to keep.** Saved entries are still there the next time anyone opens the artifact. This requires a paid plan.

5. **Bring in existing data.** If you built a tracker that saves entries and your records are in a spreadsheet, attach the file in the conversation and ask Claude to load it, for example, "Load these forty rows into the tracker."